# Glossary: the vocabulary of thinking-off requests on the Claude API

**`disabled`.** This is the thinking type that switches thinking off on Claude Opus 5 and Claude Haiku 5.5. Both models accept it only when effort is `high` or lower.

**`between_tools`.** This type belongs to Claude Sonnet 5.5 alone, where it takes the place of `disabled`. It has the same effort ceiling of `high`:

```json
{
  "thinking": {"type": "between_tools"},
  "output_config": {"effort": "high"}
}
```

**Progress update.** A progress update is a note that Claude Sonnet 5.5 writes between tool calls. Under `between_tools`, each one arrives as a `thinking` block that contains summary text, so seeing such blocks is normal. Your code sends them back unchanged with the rest of the turn.

**`invalid_request_error`.** The Claude API uses this error type, with HTTP status 400, when it rejects a `disabled` or `between_tools` setting.

**"Thinking is disabled."** In those error messages the phrase is broader than the literal value `disabled`. It also describes a request that sent `between_tools`.

**"Enable thinking."** An error that offers this remedy is referring to adaptive thinking. A request gets adaptive thinking by leaving out `thinking`, or by naming it:

```json
{"thinking": {"type": "adaptive"}}
```

**Supported platform.** Turning off thinking is stable on the Claude API, Amazon Bedrock, Amazon Bedrock (bedrock-runtime), Claude Platform on AWS, Claude Models on Google Cloud (both Anthropic managed and Google managed) and Microsoft Foundry. The pairing of model and type, and the `high` limit for Claude Opus 5, Claude Haiku 5.5 and Claude Sonnet 5.5, are identical on all of them.